To find out what Claude searched for during a conversation in a Swift app, and what came back, inspect the session's transcript. Claude for Foundation Models (beta) represents every server tool call as a `ClaudeServerToolActivity`, with details such as a web search's `query` and its eventual results held in `content`. The full conversation-wide list is available at `session.transcript.claudeServerToolActivities`.